Carmen Hosseini, who markets a chain of dental clinics, has two questions. On search, which phrases trigger her ads and how often do they show? On Facebook and Instagram, which age groups and placements produce sign-ups?

The reports in Windsor.ai for Paid Media, a Claude marketplace plugin, differ by platform and answer both. For Google Ads and Microsoft Ads, it reports search terms, keywords, impression share and Quality Score. For Meta Ads, which covers Facebook and Instagram, it reports results by age, gender, country and placement, along with creative and lead metrics. Carmen's first question goes to the search term and impression share reports; her second goes to the Meta Ads breakdown by age and placement, with lead metrics for the sign-ups.